**The Compliance API toggle**

The **Compliance API** toggle controls the Compliance API setting for the Anthropic organization created when you set up Claude Models on Google Cloud (Anthropic managed). To find it, open the Claude Console and go to the Compliance page at `platform.claude.com/data-controls/compliance`. With the setting off, the Compliance API records no activity events. Events missed during that time are unrecoverable, even if the toggle is turned on afterward.